When the "Chat" and "Cowork" choices have disappeared from Claude's message box, Claude Cowork has not been removed. Chat and Cowork have been combined, and every conversation can take on a Cowork task. This merged arrangement is called the new Claude experience. Pro, Max and Ultra subscribers receive it through a rollout, while Enterprise plans and Team plans (where it is in beta) have it only if "Chat and Cowork unified" is switched on.